**`chatAdvancedFileAnalysisEnabled` and network access (Claude Desktop v2.42304.0, 3P)**

`chatAdvancedFileAnalysisEnabled` refers to Chat's file-analysis sandbox in third-party (3P) deployments of Claude Desktop. Before v2.42304.0 (2026-10-15), that sandbox had no network access by default. The release let it reach the hosts listed in `coworkEgressAllowedHosts`, for example to install packages. Its commands run without an approval prompt, the same as in Cowork. When the list is missing or empty, the sandbox still has no network access.